**Q: Our organization's plugins stopped loading in Claude Desktop. `organizationPluginsUrl` is still in our config and the URL works, so what broke?**

The key itself is gone. Claude Desktop v4.23118.0 (2026-11-05) removed `organizationPluginsUrl` from third-party deployments, and it was marked as a breaking change. Plugins that it installed no longer load, even where the key is still set, so leaving it in your configuration won't bring them back. Offer any plugins that people still need through `allowedPluginMarketplaces` instead.